**The first `n` minutes of `--defer-shutdown-max-min <n>`**

`--defer-shutdown-max-min <n>` (Claude Code v2.1.238 or later) gives a Claude Code self-hosted runner an opening stage of `n` minutes, counted from the first stop signal. In that stage the runner serves its sessions normally, and `--startup-timeout-min` and `--kill-session-after-min` stay in force. Idle sessions remain on the runner unless `--release-idle-session-min` is also set. With that flag, the runner releases any session whose user has been idle that long, except a session you hold. Self-hosted environments are in public beta on Team and Enterprise plans.